**Legacy "hold all findings" instructions**

A line like "hold all findings for the final response" is a system prompt instruction that suppresses narration, meaning the text a model writes for the user while it works. Developers added such lines because some earlier Claude models gave frequent updates during a task. Claude Fable 5.1 already writes fewer updates than Claude Fable 5 in long tool-calling turns, so audit the prompt for this kind of instruction and take it out before you add any request for more updates.